Each tool use request in a response from Claude on Amazon Bedrock needs its own answer, formatted in the JSON structure that Claude expects. Rather than handling requests by hand, the Claude Academy Bedrock course puts the work in a single Python function that goes through all of them, executes the tools and builds one tool result part per request. That function is `run_tools()`, called as `run_tools(parts)` on the parts of Claude's response.